**Q: What does the corporate-legal diligence skill look for in a material contract?**

The diligence-issue-extraction skill in Anthropic's claude-for-legal repository has six standard checks for material contracts:

- Change-of-control provisions: whether this deal triggers them and whether consent is required.
- Assignment restrictions: whether the contract can move to the buyer.
- Exclusivity or non-compete clauses that restrict the buyer's business.
- Most favored nation (MFN) clauses, which impose pricing constraints.
- Termination rights: whether the counterparty can walk away because of the deal.
- Unusual indemnities or liability exposure.

Claude is instructed to check each material contract it reads against this list, after the materiality filter has determined which contracts get reviewed.